HTTP Basic authentication doesn't work for signing in with Claude (beta), so a back end that authenticates its OAuth app with a secret from the Claude Console puts that value in the body of the request. In that case the request leaves out the `client_assertion_type` and `client_assertion` fields. The field that replaces those two and carries the secret is `client_secret`.